**Questions to settle before connecting a solstone journal to Claude**

solstone is a personal journal platform whose connector lets Claude work from a user's journal. The answers below come from solstone's listing in the Claude marketplace.

**Will it work with my computer?** You need the solstone journal on a Mac, Windows or Linux computer.

**Does anything cost money?** The listing also requires solstone.me, which is a paid service. Its job is to give the journal an address that Claude can reach.

**Can solstone.me read what goes through it?** solstone says no. By its account, the service relays what passes and cannot read it.

**What if I reach my journal some other way?** The setup guide on support.solstone.app covers both that case and the solstone.me case.

**Must I open the whole journal to Claude?** According to solstone, you decide what Claude can see. You may share all of the journal or only parts of it.

**Will I know what Claude asked for?** solstone states that every request Claude makes shows up in your journal.

**Can I stop?** The listing says you can disconnect at any time.

**Which tools does Claude get?** There are 13: `fetch`, `get_activity_sources`, `get_entity`, `get_transcript`, `get_week`, `list_activities`, `list_entities`, `list_facets`, `list_transcripts`, `recall_memory`, `save_memory`, `search` and `suggest_correction`.